# Lab exercise: trace a cached, streamed tutoring chat

**Setup.** A language-tutoring app streams replies from the Claude Messages API on a message thread (beta, header `message-threads-2026-08-12`). The thread holds the conversation server-side, so continue requests carry only new messages and a `previous_message_id`. The app sends the same top-level `cache_control` on every request. Predict each outcome, then read the answer.

**Step 1.** The system prompt is two lines and the student says hello. Is anything cached?

*Not until the full conversation, counted with `system` and `tools`, reaches the minimum cacheable length. From then on each turn is cached, with the top-level field applied to the last cacheable block of that request's `messages`. It is a fixed field, so keep sending it unchanged.*

**Step 2.** `message_start` arrives with the response `id`, and the student has already typed a follow-up. Send it now?

*Queue it. Continuing from that `id` before `message_stop` can return a 404.*

**Step 3.** The network cuts out midway through a continue stream, and `message_stop` never arrives.

*Repeat the same continue request. If it returns `thread_already_continued` or `thread_continue_in_flight`, replay: send the full conversation from the app's own copy in a new create request.*

**Step 4.** For that new create request, a developer marks four content blocks with `cache_control` and keeps the top-level field.

*That makes five. The ceiling for a request with `thread` is 4, the top-level field included, so the API responds with a 400 `thread_unsupported_request`. This error comes before the model runs and uses no tokens. Remove at least one mark and resend.*